**`handle_browser_action(name, tool_input)` in Python**

`handle_browser_action` is an example Python dispatcher for the Claude API's browser use tool (`browser_toolset_20260801`). It picks one of your handler functions by member name, passes along the relevant input key, and raises for names it doesn't cover. The loop that runs the turn's calls catches the exception and reports an `is_error` result.

```python
def handle_browser_action(name, tool_input):
    if name == "navigate":
        return navigate(tool_input["url"])
    elif name == "left_click":
        return click(tool_input["target"])
    elif name == "type":
        return type_text(tool_input["text"])
    raise ValueError(f"Unknown or unimplemented member: {name}")
```